Four steps take a Linux developer from a downloaded Zoom Video SDK archive to a working Qt5 setup: unpack the SDK, copy its bundled Qt5 libraries (not system Qt5) into `lib/zoom_video_sdk`, add symlinks whose names drop the version number, and extend the library path. That order is the one given in `qt-dependencies.md`, the Qt5 troubleshooting guide in the video-sdk skill of the Zoom plugin in the knowledge-work-plugins repository.